`computer_use/image.py` is the file that handles screenshot sizing in the computer-use-best-practices quickstart, part of Anthropic's anthropics/claude-quickstarts repository. It ports the API's reference resize. As a result, the model sees exactly the pixels that are sent, and click coordinates stay accurate. The quickstart's README lists this among its features under the name "Correct screenshot sizing".